**Max roster size for a Claude Managed Agents coordinator? And can `self` appear twice?**

Twenty entries, and no. The roster, set in `subagents.predefined_agents` on the `multiagent_20261001` config (beta), holds up to 20 entries, with at most one `{"type": "self"}`, the entry that stands for the coordinator itself.

A second `self` would gain nothing, because each rostered agent can be spawned many times. This Python value has three entries, yet the coordinator can spawn several reviewers and several copies of itself:

```python
subagents = {
    "type": "enabled",
    "predefined_agents": [reviewer.id, test_writer.id, {"type": "self"}],
    "inline_agents": {"type": "disabled"},
}
```

`reviewer` and `test_writer` are previously created agents. A separate limit still applies: a session allows at most 25 child threads, idle ones included.